**Q: Ranking feedback themes in Claude Cowork. Isn't a count of mentions enough?**

A count alone orders themes only by how often they came up. Ask for severity too, with wording such as "count how often each shows up and how severe it is." Naming both frequency and severity gives Claude your ranking criteria. The themes in the Voice of Customer brief then come back ordered by what matters to planning, which is the order you want when the page goes into a roadmap review.